A sports-statistics service wants a counter showing how often its match-preview agent consults or updates saved team notes. The developer filters the session's events for something memory-specific, and the counter stays at zero.

With memory stores, the beta Claude Managed Agents feature that persists text documents across sessions, access shows up as normal tool activity. The store is mounted as a directory in the sandbox and the agent works on it with the standard agent toolset. Each read or write appears in the session's event stream as an ordinary `agent.tool_use` event and `agent.tool_result` event for whichever tool touched the mount.

The counter should therefore watch those two event types and pick out activity involving the store's directory, whose exact location is the `mount_path` field on the session's memory-store resource. Amazon Bedrock differs in that the agent reaches stores through service-run memory tools instead of a mount.